After an evening of timing runs, the author of a bedtime-story app on the Claude API has an awkward number. One change looks slightly faster than the current setup, but repeated runs vary by more than the difference. She is ready to flip a coin.

In a measured latency search (many speed changes weighed on an eval against the baseline, the current setup), this outcome has its own status: "can't tell". It applies when the change's seconds are within the noise, or when its quality is within the noise of the bar, the quality level that results must clear. The point estimate decides what happens next. Where it is favorable, as hers is, the change stays in play and is later tested on top of the kept changes that cost no quality or money. She records the status with a one-line reason.